Platform coverage for strict tool use, the `strict: true` tool option that makes Claude's tool inputs conform to a JSON Schema, spans seven offerings. All of them expose it through the Messages API:

- Claude API
- Amazon Bedrock
- Amazon Bedrock (bedrock-runtime)
- Claude Platform on AWS
- Claude Models on Google Cloud (Anthropic managed)
- Claude Models on Google Cloud (Google managed)
- Microsoft Foundry

Its status is "Available" on each, for all models.